An operations engineer has a hook in Claude Code that calls a tool on an MCP server before certain actions run. The server drops its connection now and then. Lately, when that happens, the action itself is sometimes refused. For her the check is only advisory, and she would like work to carry on.

The hook is an `mcp_tool` hook, and its failure behavior changed in Claude Code 2.1.353 (December 18, 2026). In some cases, when the server's connection or session is lost, such a hook blocks the action that it guards. To let the action proceed, she adds this field to the hook:

```json
"onFailure": "continue"
```

The setting goes on the hook itself. A hook whose check really should stop the action is better left without it.